**Q: There's a folded-up block near the bottom of the morning-plant-pulse short page called "Data problems". What would I find if I opened it?**

"Data problems" is the eighth part of the short Operations page in the Claude for Manufacturing plugin. It is collapsed, and only the footer follows it. It covers these items:

- Waiting on a decision
- Other gaps
- Run assumptions
- Part-number normalizations
- "Mismatched records · N", for classes 1–5 and 8 only
- Integrity flags
- Checked, nothing wrong

Note the limit on "Mismatched records · N": it takes in classes 1–5 and 8, and no other class.